**First week as admin here. Is OpenTelemetry configured somewhere in the Claude Console, and do I have to name the thing I create?**

Yes to the first, no to the second. Your organization's OpenTelemetry settings page is at https://platform.claude.com/settings/opentelemetry. What you create there is a destination, which tells the Claude API where to send spans and how to authenticate.

1. Click **Add destination** on the settings page.
2. Fill in the fields. **Name** is optional, though a label like "Acme's observability platform" works.
3. Click **Add destination** again to save.

The button that opens the form and the one that saves it share the same label. Adding a destination takes the admin role, which you have.